The ip-clause-review memo, produced by a skill in Anthropic's ip-legal plugin, follows a fixed order. The work-product header comes first, followed by the bottom line, the assignment gap check, clauses by severity, consistency flags, a jurisdiction note and approval routing. Its content tells the lawyer what each IP clause does, how it deviates from market or from the team's standard position, what the risk is and, where appropriate, the specific redline to propose. The stated goal is "a memo the lawyer can act on in one pass."